`anthropic_beta_agent`, `anthropic_beta_environment`, `anthropic_beta_vault`, `anthropic_beta_vault_credential`, `anthropic_skill`, `anthropic_beta_skill`, `anthropic_beta_memory_store`, and `anthropic_beta_memory` are Claude Managed Agents resources that the Anthropic Terraform provider can use on Claude Platform on AWS and equally on Claude Models on Google Cloud (Anthropic managed). Types with `beta_` in the name call a beta API. `anthropic_beta_deployment` is the exception between these two platforms, appearing in the Google Cloud list and not the AWS one.